Sample question-and-answer turns for a pub-quiz generator live in a key-value store, one message per entry. The Go loader decodes each entry into its struct and then attaches the raw bytes as well, the same routine it applies to whole Claude API requests. Some keys still vanish from the outgoing messages.

In the Anthropic Go SDK, a single `MessageParam` or `ToolUnionParam` is itself a union, a value that holds one of several variants. If `UnmarshalJSON` fills a variant, the SDK sends that variant and not the raw JSON. For such values the decode step must be skipped, leaving `param.SetJSON` (SDK v1.20.0 or later) as the only call:

```go
var msg anthropic.MessageParam
param.SetJSON(b, &msg) // b is the stored JSON; no UnmarshalJSON first
```

The two-call routine remains correct for a full `MessageNewParams`.